Averages hide the expensive end of a cost distribution. For Claude Fable 5 alone on 10 routine problems selected from BrowseComp, a browsing-agent benchmark, Anthropic recorded $33 USD per run at the 90th percentile and a peak of $84 USD, spent on a run whose answer was wrong. The matching figures fell to $12 USD and $42 USD, within a measurement band of about 20%, once Fable 5 passed work to one Claude Sonnet 5 worker. That 90th-percentile cost, about a third, beat the average saving of about half. The Claude Platform architecture behind it is the orchestrator strategy.